A graduate student has just received her first dataset of gene expression measured cell by cell. Her advisor tells her to check and filter the data before any analysis, and she doesn't want to write those checks from scratch.

The Single-Cell RNA QC skill in Anthropic's Bio-Research plugin handles this step. It's one of the plugin's five analysis skills, and it performs automated quality control (QC) for single-cell RNA sequencing (scRNA-seq) data following scverse best practices.

She should first look at her file type, since the skill supports `.h5ad` and `.h5` files. It applies MAD-based filtering and produces comprehensive visualizations. In the plugin's single-cell analysis workflow, QC comes first, and the scvi-tools skill follows for integration, batch correction and cell type annotation.